**Verification worked for a while, then a Claude Managed Agents grant arrived with a `kid` that isn't in my cached key set. What should my server do?**

Refresh the key set. Anthropic rotates the keys that sign workload authorization grants (short-lived JWTs that identify an agent and its organization; beta and available by request), so a cached copy can go stale. Your authorization server needs two triggers: a regular refresh, and another whenever a grant's `kid` header names a key you don't recognize. Fetch only after `iss` matches a stored customer issuer. Read `/.well-known/openid-configuration` under that URL, confirm that its `issuer` equals the URL, and load the keys from its `jwks_uri`.